Say three Claude API workspaces share a customer-managed encryption key and an AWS key policy lists only some of them. Validation could pass while the key management service (KMS) refuses the rest, because it tests no more than one workspace. A full check sends a Messages API request in every workspace on the key, each with an API key able to act there. Find those workspaces by listing them with `include_default=true` and matching the key's ID against `external_key_id`. Do this whenever the Admin API's `POST /v1/organizations/external_keys/{external_key_id}/validate` returns a `status` of `success` after an organization webhook (beta) key event.